Blank entries looked like clutter, so the developer of a restaurant-reservation agent wrote a cleanup step that removes empty content from Claude's turn before sending tool results back. Some Claude API requests now fail with a 400 `invalid_request_error` whose message contains:

```text
`thinking` or `redacted_thinking` blocks in the latest assistant message cannot be modified. These blocks must remain as they were in the original response.
```

This error can occur when the thinking blocks in a request do not match what the API returned. The message opens with the position of the offending block, for example `messages.1.content.0`.

With tool use, every `thinking` and `redacted_thinking` block from the assistant turn has to go back exactly as received. A block whose `thinking` field is empty counts too, so the cleanup step must leave it alone. Any filter that selects blocks by type before resending has to include both `thinking` and `redacted_thinking`.